**Four PD-L1 structures compared**

The `target/` folder of the Binder Gauntlet sample, part of a miniprotein binder design guide in Anthropic's life-sciences repository, holds four Protein Data Bank (PDB) entries for human PD-L1. All four matter because of one surface. PD-L1 (programmed death ligand 1, gene *CD274*) is an immune-checkpoint ligand blocked by several approved antibody drugs, and its N-terminal IgV domain carries the face where the receptor PD-1 binds.

| Entry | What is bound to PD-L1 | Role in the sample |
|---|---|---|
| 4ZQK (X-ray, 2.45 Å) | Human PD-1 | Choosing the site from the PD-1 footprint; the PD-1 chain is the natural-partner positive control |
| 5IUS (X-ray, 2.9 Å) | An engineered high-affinity PD-1 variant | Second positive control |
| 5C3T | Nothing; the PD-1-binding IgV domain alone | Unbound view of the construct |
| 5X8L | The Fab of an approved anti-PD-L1 antibody | Optional; shows which part of the face a therapeutic antibody covers |

The first two entries form a pair. In 4ZQK the natural receptor marks out the site, and the PD-L1 chain spans the IgV construct with UniProt numbering. In 5IUS the same face appears again, held more tightly by the engineered variant. Entry 5C3T removes the partner altogether, and 5X8L, the only one of the four marked optional, replaces it with an antibody fragment.

These are not the only public structures. A PDB search by UniProt accession Q9NZQ7 turns up further antibody complexes, small-molecule-induced dimers and the two-domain ectodomain. According to the sample's README, four or five entries are plenty for a first run.